Attachments in RT are handled by three tools available to Claude: `get_ticket_attachments`, `get_attachment` and `save_attachment`. Two of the names begin with `get` and one begins with `save`. The trio is part of a list of 17 tools belonging to RT (Request Tracker), the Claude marketplace MCP server that connects Claude to a live RT instance using the REST2 API.